**On call, sandbox calls failing: what's the shortcut I shouldn't take?**

*Our agent's script uses a key from another Claude organization and is being rejected from a `limited` Managed Agents cloud sandbox. I have admin access to the org that runs the session and several ideas.*

Skip the credential swap. Do not replace the other organization's key with an API key or an access token from the session's organization, the one that runs the session. For Claude Managed Agents (beta), the path is to find the Claude API calls that the limited-sandbox restrictions affect and move them out of the sandbox. If one call can't be moved, check whether you can trust the organization that owns its credential. A trusted organization's credentials lose their exemption when a call triggers a Claude Code routine.